**Q: I've got a CSV that my Claude Managed Agents session should work on. What's the PHP call to get it onto the platform, and what do I keep from the response?**

Upload it with `$client->files->upload()`, wrapping an open file handle in `FileParam::fromResource()` along with its content type. With PHP SDK 1.0.0+:

```php
use Anthropic\Core\FileParam;

$csvPath = 'data.csv';
$file = $client->files->upload(
    file: FileParam::fromResource(fopen($csvPath, 'r'), contentType: 'text/csv'),
);
echo "File ID: {$file->id}\n";
```

Keep `$file->id`, which is the file ID. The upload call sits on `$client->files`, whereas sessions sit under `$client->beta->sessions`. To make the CSV available to the agent, pass that ID as a file resource, for example in `resources` when creating the session.